At a wholesale flower market, one agent may reprice unsold stock and the others may only read prices. The developer needs the login server to hand the repricing permission to that agent alone.

For self-hosted Claude Managed Agents with Keycloak accepting the deployment's workload authorization grants, each scope of the MCP server is built from three pieces:

1. A realm role that holds no other role. It stays out of the default roles and out of every group.
2. A client scope with the scope's name, and with that role assigned on its **Scope** tab.
3. That client scope added to the deployment's client as optional.

The assignment in the second piece matters most here, because a scope with no role goes to every agent. The client scope also needs its token setting and audience mapper. Only the repricing agent's Keycloak user is then given the role.